Between 1 and 16 limit changes fit in one request that updates a workspace's rate-limit overrides on the Claude API, so an empty list falls below the minimum. Each change pairs a limiter `type` with a `value`, and such a pair is a `BetaWorkspaceRateLimitUpdateValue` object. The pairs are sent together in the `limits` array, which is the request body field of the beta Set Workspace Rate Limits endpoint (`POST /v1/organizations/workspaces/{workspace_id}/rate_limits/{rate_limit_id}`).